An alert at Schwab counts as open in either of two cases: its status is New, or its reply type asks for action. That definition comes from the Claude for Financial Advisors plugin's rules for reading Schwab, which also permit Claude to use the read-only service-request status feed. Status and reply type arrive together with subject, type, priority and date, a set the plugin considers enough for a read, from the tool `schwab-as-list-alerts`.